Capping a Claude Managed Agents (beta) session at $25.00 of list-priced spend means sending the string `"2500"`, because the figure is expressed in cents; `"500"` would be $5. The string is the `amount` inside `max_list_cost`, next to `"currency": "USD"`. That object belongs to the `budget` field of the CreateSession request, whose type is `limit`.

```json
{
  "agent": "agent_abc123",
  "environment_id": "env_abc123",
  "budget": { "type": "limit", "max_list_cost": { "amount": "2500", "currency": "USD" } }
}
```